`items.actor` is a read-only nested attribute of the `anthropic_effective_spend_limits` data source in the Anthropic Terraform provider. It holds one of two variants. The `scoped_api_key_actor` variant has a single String field, `scoped_api_key_id`. The `user_actor` variant has four fields: the Boolean `deleted` and the Strings `email_address`, `name` and `user_id`, the last being the tagged ID of the user.

```hcl
data "anthropic_effective_spend_limits" "all" {}

output "actors" {
  value = [for row in data.anthropic_effective_spend_limits.all.items : row.actor]
}
```